A job shop's office manager asks for a price and learns that labor and overhead figures were never entered. He wants to know what he can still get today and how to unblock the rest.

With rates missing, the quote-build skill in Anthropic's Claude for Manufacturing plugin still produces everything those rates do not touch:

- material at the price actually paid on a named PO, with its date
- the setup amortization structure at each quantity, with dollar values blocked
- outside processing and tooling, where sourced
- the date check against shop load

It names each missing rate, the lines each one blocks, and two ways to set it. He can say *"update our labour rate"* to record it on the plant's rates page, or set `MFG_LABOR_RATE` / `MFG_BURDEN_RATE` in the environment. The skill also has Claude say that the quote completes as soon as the rates are set.